**Q: I saw something called LetsFG in the Claude marketplace. What does it actually do?**

LetsFG is a travel plugin listed in the Claude marketplace under the title "Book the best flights or hotels." It compares flight options, hotel options and the real cost of a trip before you pay anything, and then it books the flight or the hotel on your behalf. The listing builds on two ideas: the cheapest ticket is not always the cheapest trip, and the same hotel room is not the same price everywhere. In practice LetsFG does two jobs in sequence, checking first and booking second.